**Granted Claude Code, still locked out**

Marcus, a data analyst, was added to a group whose custom role includes Claude Code, but he still can't access it. His company is on a dual-seat Claude Enterprise plan, which has two seat types: Chat and Chat + Claude Code. Marcus holds a Chat-only seat.

On these plans, custom roles don't override seat-level restrictions. A member on a Chat-only seat has no Claude Code access even when the custom role grants it, so editing the role further won't help Marcus.

The limit works in the other direction too. His colleague Lin has a Chat + Claude Code seat, but her custom role doesn't grant the chat capability, so she has no chat access whatever her seat type. Their admin needs to plan the role structure together with seat assignments.